A crossword-hint prototype is about to become a paid feature. During the trial its developer used a key that never seemed to run out, and she is tempted to copy it straight into the production settings.

That key is a long-term bearer token, one of two types of Amazon Bedrock API key accepted by Claude in Amazon Bedrock (`bedrock-mantle`). A long-term token stays valid until its expiration date, and one without an expiration date never expires. Its permissions are those of the IAM user it belongs to.

AWS recommends long-term tokens only for exploration. The prototype qualified, and the paid feature does not. For long-lived access, the recommended path is a Bedrock service role with AWS-managed keys: an administrator provisions it and grants `iam:PassRole` on its ARN, and Bedrock assumes it on the developer's behalf when the API is called.